Writing a first draft from nothing and tightening the wording and structure of existing text are both jobs that Claude can take on in Google Docs. The writer reviews what Claude proposes as a suggestion, then applies or dismisses it. This is the work of Claude for Google Docs, one part of the beta add-on Claude for Google Workspace.